**Lab exercise: from an empty file to a first message on Claude Managed Agents (Ruby)**

*Assignment.* Given a `client` from the Ruby SDK and an `environment` created earlier, write code that defines a coding agent on `claude-opus-5-6`, starts a session with it, prints the session's trace link and asks for a review of the auth module.

*Solution.*

```ruby
agent = client.beta.agents.create(
  name: "Coding Assistant",
  model: :"claude-opus-5-6",
  system_: "You are a helpful coding assistant.",
  tools: [
    {
      type: "agent_toolset_20260401",
      default_config: {permission_policy: {type: "auto"}},
      configs: [
        {name: "web_fetch", enabled: false},
        {name: "web_search", enabled: false}
      ]
    }
  ]
)

session = client.beta.sessions.create(
  agent: {type: "agent", id: agent.id, version: agent.version},
  environment_id: environment.id,
  async_tools: {type: "enabled"},
  title: "Quickstart session"
)
puts "Trace: https://platform.claude.com/workspaces/default/agents/sessions/#{session.id}"

stream = client.beta.sessions.events.stream_events(session.id)

client.beta.sessions.events.send_(
  session.id,
  events: [{
    type: "user.message",
    content: [{type: "text", text: "Review the auth module"}]
  }]
)
```

*Marking notes.* The agent is reusable and versioned. Full credit requires `system_:` with its trailing underscore, and the solution gives the model as a Symbol. In production the `create` call belongs in setup, with the ID stored for later sessions.

The session call names its agent through a hash of `type`, `id` and `version`, names its environment through `environment_id:`, and adds `async_tools:` and a `title:`.

The printed URL is correct as written only when the API key belongs to the Default workspace. Otherwise `default` is replaced with the workspace ID.

The request is posted with `send_`, as one `user.message` inside the `events:` array, and its text is a block inside the `content` array.

One piece remains to be written. Because the toolset uses the `auto` permission policy, a tool call can pause for approval, and a loop over `stream` has to answer it, with `deny` if nobody is watching.